Half of a team building a choir sheet-music organizer works in Claude Code. The other half uses a different coding environment and has been asking colleagues to forward Claude API answers over chat.

Both halves can have the `claude-api` skill, which gives Claude up-to-date reference material for the Messages API and Claude Managed Agents (beta). Claude Code users already have it, because the skill comes bundled and requires no installation.

The others can install it, since `claude-api` is an open-source Agent Skill published in the Anthropic skills repository at https://github.com/anthropics/skills. The condition is that their environment supports Agent Skills. The `npx` install command is:

```bash
npx skills add https://github.com/anthropics/skills --skill claude-api
```

Once it is installed, typing `/claude-api` invokes it manually.